A spreadsheet of prompt sizes recorded on an earlier Claude model will run low once the application switches to Claude Mythos Preview or to Claude 4.7 or a later model. If those sizes are in tokens, the smallest units of a language model, a prompt logged at 2,000 would come to roughly 2,600, although its wording is untouched. Token counting on the new model gives the exact replacement values. The cause of the gap is the newer tokenizer, which yields approximately 30 percent more tokens for identical text.